To audit what members may do in the standalone Claude Science desktop app, look through the effective organization settings, the enforced settings that the Compliance API returns for an organization. Connecting Modal cloud compute is reported by `claude_science_modal_enabled`, and using scientific model endpoints by `claude_science_scientific_model_endpoints_enabled`. Adding custom skills maps to `claude_science_custom_skills_enabled`, and adding custom connectors to `claude_science_custom_connectors_enabled`. Whether the app has memory on appears as `claude_science_memory_enabled`. Members' use of SSH hosts with Claude Science is reported by `claude_science_ssh_hosts_enabled`.